**What does "Unassigned" mean for a user in Claude for Government? Can they still use the models?**

An **Unassigned** user is someone in your Claude for Government organization who has no seat on any seat tier, and such a user has no model access. The label covers everyone without a seat except one case: a new person from your directory who was held back because a tier was full isn't added to the organization yet. To give an Unassigned user access, an organization owner can choose a tier for them, and a tenant administrator can do the same from your organization's admin view. Adding more seats later seats an Unassigned user automatically only if they are in a directory group mapped to a tier.